Property IDs, property search, owner search, unit mix, demographics and financial forecasts each appear in the name of a tool in one real estate plugin for Claude. The six property tools are `get_property_ids`, `search_properties`, `search_by_owner`, `fetch_property_unit_mix`, `fetch_property_demographics` and `fetch_financial_forecast`. The plugin that lists them in the Claude marketplace is Yardi Matrix.